Sam, an analyst at a nonprofit writing his first Zoom chat bot, sends a simple greeting as a single text field and never sees it appear in the conversation. According to the Zoom plugin's Team Chat troubleshooting guide, in Anthropic's knowledge-work-plugins repository, incorrect content format is a common reason chatbot messages do not appear, and a bare text object is the wrong format:

```javascript
{ "text": "Hello" }
```

A Zoom chatbot message must instead wrap its text in a `content` object whose `body` is an array of items, each with a `type`. For a plain greeting the item's type is `"message"`:

```javascript
{
  "content": {
    "body": [
      { "type": "message", "text": "Hello" }
    ]
  }
}
```

Sam restructures his payload to this nested shape and sends the greeting again.